**The Skills API**

The Skills API is the route for installing an Agent Skill on the Claude API: the developer uploads the skill through it. An Agent Skill is an organized folder of instructions, scripts and resources, centered on a SKILL.md file, that an agent loads on demand. Uploading through the Skills API corresponds to the install step, the fourth of the five creation steps that Anthropic lists, and testing on real tasks follows it.